**Re-invoking a skill in Claude Code**

Re-invocation of a Claude Code skill has two outcomes, depending on the skill's rendered content. If Claude invokes a skill again and the rendered `SKILL.md` content is identical to the copy already in context, Claude Code adds a short note that the skill is already loaded and skips the second copy. If the rendered content differs, Claude Code appends the full content again. A difference arises when the arguments changed or when a dynamic context command in the skill produced new output.